Jonas has a long Claude Code conversation open in one terminal tab. In a second tab he updates a plugin, switches back, and finds the session behaving exactly as before.

Nothing failed. A running Claude Code session works with the plugin set it loaded at startup or at the most recent reload. After a change made outside the `/plugin` panel, the session needs a reload. That covers four actions: installing, updating, enabling, and disabling a plugin.

Jonas has two ways to pick up the update. He can type this in the open session:

```
/reload-plugins
```

He can also start a new session, which loads plugins at startup. Since he wants to stay in his current conversation, `/reload-plugins` suits him. The same step applies if he later enables or disables a plugin outside the `/plugin` panel.